Sort the calls in a Google Cloud Storage setup for Enterprise Frontier Safeguards (beta) into two groups, and you know where the beta header is your job. Workspace requests that set `inference_data_privacy` go out from the `ant` CLI and the Anthropic SDKs without it, so you pass `efs-2026-10-01` yourself. The other group acts on the record that Anthropic keeps of your bucket, called an External Storage in the Claude Platform Admin API, and there the tooling sends `anthropic-beta: efs-2026-10-01` unasked.